**Glossary: terms for changing effort partway through a Claude conversation**

**Per-message effort.** A Messages API capability that sets a new effort level for later turns of a conversation. The developer adds a `role: "system"` message with empty `content` and puts the new level in `output_config.effort`. The request's top-level effort value does not change, so the cached prefix still matches. Every platform that offers the capability labels it beta, and each platform enables it only for select models.

**Beta header.** The mechanism that opens experimental features and new model capabilities to developers before those features join the standard Claude API.

**`mid-conversation-output-config-2026-07-01`.** The beta value that per-message effort requires. A request that lacks the beta header returns a 400 error reading `messages.N.output_config: Extra inputs are not permitted`, where `N` is the index of the `system` message in `messages`.

**`anthropic_beta`.** An array in the request body of the Amazon Bedrock InvokeModel API, the offering called Amazon Bedrock (`bedrock-runtime`). On that API the beta value belongs in this array in place of a header:

```json
"anthropic_beta": ["mid-conversation-output-config-2026-07-01"]
```

**Session-level effort.** The option for developers who build on Managed Agents, where per-message effort is not available. Overriding the agent's model settings sets the effort for a session rather than for individual turns.